Planning a week-long cycling trip takes a travel startup's Claude API agent many rounds: it calls a route service, a weather service and a lodging search, reads what comes back, and calls again. The team knows the total spend but cannot explain which part of the design drives it.

For an agent loop, a cost profile built from the code asks two questions. How many turns deep does the loop run? Do bulky tool results accumulate across those turns? The developer follows the loop, notes the typical number of turns per itinerary, and checks whether the long lodging listings from early turns are still in the history sent on later ones.

These are structural facts that usage reports cannot show. They size the loop hygiene lever, a free win. Before pruning history on the client, consult the Preserved thinking page, which governs which history edits are valid.